**Agents that read web pages: what to adjust for 0.20.0**

A research agent that made 40 fetches in a session on self-hosted Claude Managed Agents 0.20.0 would add 40 model requests to the inference provider's bill, one for each call. The same agent could also be refused a URL that worked on 0.18.0, because 0.20.0 limited fetching to URLs from certain sources. Moving the URL from the system prompt into a user message makes it fetchable. Both effects come from that release's changes to the `web_fetch` tool.